**Q: I'm new to this. What actually goes on my website so that a customer can kick off a Zoom co-browsing session?**

The get-started example in the Zoom plugin from Anthropic's knowledge-work-plugins repository does four things on the customer side of the Zoom Cobrowse SDK. It loads `https://cobrowse.zoom.us/sdk.js` in a script tag, fetches a JWT from your site's own token server, creates a `ZoomCobrowse` object with `sdkKey` and `token`, and calls `await cobrowse.startSession()`.

```html
<script src="https://cobrowse.zoom.us/sdk.js"></script>

<script>
async function startCobrowse() {
  // Get token from your server
  const token = await fetch('/api/cobrowse-token').then(r => r.json());
  
  const cobrowse = new ZoomCobrowse({
    sdkKey: 'YOUR_SDK_KEY',
    token: token.jwt
  });
  
  const session = await cobrowse.startSession();
  
  // Display PIN to customer
  alert(`Your session PIN: ${session.pin}`);
}
</script>

<button onclick="startCobrowse()">Start Support Session</button>
```

In this example the customer triggers the function by clicking the "Start Support Session" button.